A link to megascenes.com and a skill for handling requests for colorized photos come packaged together in one Claude marketplace plugin. The link is provided by the connector Megascenes Colorize Photos, and the skill carries the name colorize-photos. These two components are what is included in the plugin listed as Colorize Photos.